**Worked example: bringing an existing voice agent to Speko**

Suppose a developer already has a voice agent, a program that talks with people on the phone, configured in Retell. The developer wants to try the same agent on Speko, a voice AI platform, using the Speko plugin from the Claude marketplace. The plugin's listing describes capabilities that cover each stage.

**Convert the configuration.** The developer gives Claude the Retell config and asks for a Speko version. Through the plugin, Claude can turn that config into a Speko draft. Configs from Vapi, LiveKit and Pipecat can be converted in the same way.

**Test without calling anyone.** Claude can build voice agents through the plugin and try them in a simulated conversation. No phone rings during this kind of test.

**Work on the agent.** The plugin's tool list includes these agent management tools, grouped here by what their names suggest:

- Lifecycle: `agents.create`, `agents.duplicate`, `agents.deploy`, `agents.delete`
- Inspection: `agents.get`, `agents.config_structure.get`, `agents.graph.get`, `agents.calls.list`
- Changes: `agents.graph.replace`, `agents.apply_prompt_fix`, `agents.apply_stack_fix`

**Give it a number.** The developer wants the agent to answer calls from other people, which are called inbound calls. Claude can buy a phone number through the plugin so that the agent takes them. One condition applies: the purchase comes after a short business declaration.

The path in this example runs from another platform's config to a Speko draft, through a simulated test, to an agent with a number for inbound calls.